**Which directory do I run things from when deleting the worker token signing key on Docker Compose? This is self-hosted Claude Managed Agents 0.15.0, mid-upgrade, after a possible encryption key leak.**

Stay in the old Compose directory, and do this right after the database backup. If you had already upgraded, you would stop running work first and use the running stack's directory throughout. On 0.15.0 or earlier the server's service is named `cma-onprem`; on later releases it is `cma-server`.

```bash
docker compose stop cma-onprem

echo "DELETE FROM store_config WHERE key = 'worker_token_key';" \
  | docker compose exec -T postgres sh -c 'psql -U "$POSTGRES_USER" -d "$POSTGRES_DB"'
```

Every server must be stopped before the delete. When the new release starts, it creates another signing key.